Tokens are the form in which Claude processes text. When Claude is given text to evaluate, that text, which is a series of characters, is encoded into a series of tokens. Someone interacting with a language model at the text level typically does not see them. They become relevant when examining the exact inputs and outputs of the model.